**`archived_at` and `updated_at`**

`archived_at` and `updated_at` are date-time fields on each item from List Memory Stores (Amazon Bedrock), a beta Claude API endpoint. `archived_at` gives the time the memory store was archived and is null if the store hasn't been archived. `updated_at` gives the time the store was last changed. Archiving the store sets `updated_at` too, but only the first time.